**Q: Can someone paste a simple, working config file for a Claude Code plugin?**

The file you want is the manifest, a JSON file called `plugin.json` that tells Claude Code the plugin's name and describes it. For a plugin directory named `my-first-plugin`, save this as `my-first-plugin/.claude-plugin/plugin.json`:

```json
{
  "name": "my-first-plugin",
  "description": "A greeting plugin to learn the basics",
  "version": "1.0.0",
  "author": {
    "name": "Your Name"
  }
}
```

Swap in your own values. The top-level `name` is required and can't contain spaces, `version` is optional, and `author` is an object that needs its own `name`. The manifest accepts other fields too, but these four are enough for a first plugin.